**`read_only` versus `read_write` when attaching a store**

`read_only` and `read_write` are access settings for a memory store (beta) attached to a Claude Managed Agents session. A memory store holds information that persists across sessions. `read_only` fits a session whose agent merely consults shared reference material, since such a session has nothing to add. `read_write` is best reserved for sessions that really do contribute new memories. With write access limited in this way, fewer sessions can be responsible for new entries, and the origin of a store's growth is easier to track.